**I'm a developer and curious about the mechanics. How does Claude produce an .xlsx or a PowerPoint deck at all?**

Anthropic gave Claude access to a private computer environment. Inside it, Claude can write code and run programs, and that is how it produces the files and analyses a user asks for. Anthropic's September 9, 2025 announcement of the file creation feature describes this under the heading "How it works: Claude's computer." Spreadsheets, documents, slide decks and PDFs are the formats the feature covers in Claude.ai and the desktop app.